Before citing a recorded agent experiment in a course, a university lecturer wants to know who did the work and whether the answers were visible to it. For the as-tool example run in anthropics/single-agent-loop-kit, dated 2026-10-09 and run with `KIT_MODEL=claude-opus-5`, the README answers both questions.

Claude Code did the work from the kit's runbook prompt, with one difference. The person asked for a single change, the `diagnostics` subagent called as a tool (step 4 of the runbook), instead of the returns fold, which was the change made in the first example run. Claude Code did not see `ANSWER-KEY.md`, the `single_loop/` directory or that first example run. The lecturer can describe it as a runbook session with one substituted change, done without those three materials.